The International Rescue Committee's (IRC) pilot in Burkina Faso used Claude to build offline HTML dashboards that visualize frontline health facility data. Asked by Anthropic about the results so far, Kristy Crabtree, the IRC's Global Lead of Technology for Programs, said the Burkina Faso team wanted to continue using the dashboards. She thought the team "might protest if we refused." Her explanation was that the team was already taking action based on the visualizations.